# Building the chat query for a blocked project delete (Compliance API, Python)

In Anthropic's Compliance API, a classic project (one where `is_coordinated` is `false`) cannot be deleted while chats are attached. Clearing it means finding those chats, and the chat list endpoint has a rule about its filters: `project_ids[]` works only alongside at least one `user_ids[]` value. The user IDs come from the List organization users endpoint.

In this Python sketch, `http` is a `requests.Session` already set up with your key, and `base` is the API's base URL.

```python
def list_project_chats(http, base, project_id, user_id):
    # GET /v1/compliance/apps/chats?user_ids[]={user_id}&project_ids[]={project_id}
    params = [("user_ids[]", user_id), ("project_ids[]", project_id)]
    return http.get(f"{base}/v1/compliance/apps/chats", params=params)

def delete_chat(http, base, claude_chat_id):
    return http.delete(f"{base}/v1/compliance/apps/chats/{claude_chat_id}")

def delete_project(http, base, project_id):
    resp = http.delete(f"{base}/v1/compliance/apps/projects/{project_id}")
    has_conflict = resp.status_code == 409
    return resp, has_conflict
```

`list_project_chats` takes `user_id` as a required argument so that the project filter is never sent alone.

`delete_project` tests the status code and ignores `error.type` when looking for a conflict. A 409 means the request was well-formed and authorized but clashes with the resource's present state. Its body has the type `invalid_request_error`, which 400 responses carry as well, so the type alone cannot separate a malformed request from a conflict.

When the 409 comes from a classic project with chats, its message tells you to delete or detach all chats and try again. The order of calls is:

1. Enumerate user IDs through List organization users.
2. Call `list_project_chats` for those users.
3. Call `delete_chat` for every chat found.
4. Call `delete_project` again.